`concepts/api-architecture.md` is the file on API design in `build-zoom-rest-api-app`, the Zoom REST API reference skill of the partner-built Zoom plugin in Anthropic's knowledge-work-plugins repository. It covers base URLs, regional endpoints, the rules for the `me` keyword, the difference between a Meeting ID and a UUID, double-encoding and time formats. In the skill's Quick Start Path for newcomers, this file is step two, placed after the preflight checks and ahead of setting up authentication.